`speed: "fast"` is the request setting associated with Fast Mode on Claude Platform. On Claude Opus 5.6 and Claude Sonnet 5.6 it returns HTTP 400, unless the Fast Mode page lists it for the platform in use. Availability therefore depends on the platform, so check that listing before adding the field to requests for either model.

The field in a request fragment:

```json
{"model": "claude-opus-5-6", "speed": "fast"}
```